**When an `ant` request goes out without its piped body**

The `ant` CLI for the Claude API can send a request that lacks its stdin body and print no warning about it. This can happen when another command generates the JSON or YAML and pipes it in too late. To avoid the problem, let the generating command write its result to a file, and afterward run `ant` with that file attached to standard input. The shell form for this is a redirect such as `< body.json`, used in place of the pipe.